A database consultant hears that an aid agency's clinic numbers arrive in mismatched spreadsheets and asks why headquarters doesn't issue one form to every clinic. For the International Rescue Committee (IRC), that isn't within its power. National ministries of health run most of the facilities that the IRC supports, so the IRC can't control what data gets collected or how. Formats differ from country to country, and even between sites in the same region. In much of sub-Saharan Africa, a number starts life in a paper register at the facility. Sometimes it lands in DHIS-2, a digital health system. More often it stays on paper until IRC staff transfer the aggregate numbers into Excel by hand, which is time consuming. This was the situation that the IRC's pilot with Claude Enterprise addressed.